**How a tunnel's leaf certificate is tied to its registered CA**

One direct signature and one matching identifier link the two: a certificate authority (CA) registered on the tunnel signs the leaf itself, without intermediates, and the leaf's `AuthorityKeyIdentifier` equals that CA's `SubjectKeyIdentifier`. `ExtendedKeyUsage` may be left out, but when it appears it includes `serverAuth`. The leaf is also within its validity dates, with a key of at least RSA 2048-bit or ECDSA P-256 and a signature of at least SHA-256. In MCP tunnels on Claude Platform (research preview), these rules govern a self-issued server certificate, the one the proxy presents during inner TLS.